**Q: I just inherited a GA4 property and have no idea how it was set up. I figured the audit skill in PaidSync's Claude plugin only reviews key events. True?**

No, it is broader than that. The `ga4-property-audit` skill in Google Analytics Skills by PaidSync.ai audits a Google Analytics 4 (GA4) property end to end. Key events are one item among several: the audit also covers property settings, data streams, enhanced measurement, data retention, custom dimensions, the Google Ads link and internal traffic. The plugin has a separate skill, `ga4-key-events-check`, that concentrates on whether key events count real results, and another, `ga4-tracking-fix`, that fixes setup problems an audit finds.